A debate-practice app wants rebuttals to arrive quickly, so its Go developer intends to request faster output on every agent the service creates, whatever the model.

In self-hosted Claude Managed Agents, the request is fast mode: `speed` (`Speed` in Go and C#) set to `"fast"`. It shouldn't be a blanket default, because two separate conditions apply and they fail at different moments. First, the server must accept fast mode for that model; if not, saving the agent fails with `fast speed not supported for model`. Second, the inference provider must actually serve the model in fast mode; if not, the save goes through but the agent's turns can fail. A successful save therefore confirms only the first condition. The developer should set `Speed` where both are known to hold and leave the field out everywhere else.